End customer requests, meaning Claude API requests generated by customers who use Claude through your product or platform, arrive under your organization. Anthropic ties each request to the organization that calls the API, and that organization is yours. Whether the customers ever see the name Claude makes no difference to this. User profiles are the Claude API feature that lets Anthropic tell each end customer's share of that traffic apart.